To produce a spreadsheet, document, slide deck, PDF or analysis for a user, Claude writes code and runs programs. It does so in a private computer environment, access to which Anthropic described in its September 9, 2025 announcement. This environment is the mechanism behind file creation, the feature that returns ready-to-use files in Claude.ai and the desktop app.